A welcome email can be directed at only some of an event's registrants, chosen by how recently they signed up and where they are traveling from. One sample request asks Claude to draft such an email for people who registered within the last 48 hours and are coming from New York. It illustrates running a campaign to new registrants, a use listed for the RSVPify connector in the Claude marketplace.